**Replying `continue` after a cut-off reply in Claude Code**

Typing `continue` in an interactive Claude Code session asks Claude for the rest of a reply that was cut off at the output token maximum. It applies when Claude wrote some text before the cut, and that text remains in the conversation.

```text
continue
```

To avoid reaching the limit in the first place, request the output in smaller pieces, such as one file or one section per reply.